When an external OIDC or SAML enterprise connection is the origin of an Identity Assertion JWT Authorization Grant (ID-JAG), the MCP server's authorization server has to validate that grant before returning an access token to the MCP client. This is the accepting half of MCP Enterprise-Managed Authorization. Customers on the Enterprise, B2B Pro, or B2B Essential plans of Auth0 have an early access feature for it, named Cross App Access for Resource Apps.